Meeting the program requirements of Enterprise Frontier Safeguards (EFS), Anthropic's beta program, can be slow, so start on them during review if your company means to accept the EFS terms. Anthropic sends the outcome by email. Until then, the expected decision time and anything needing a reply or a second attempt are listed on the application's page in the Verification Portal.